The setup component of a Claude Enterprise MCP tunnel stack runs before Argo CD applies the Application's manifests. For that reason, the Secret that holds the setup token (`tunnel-setup`) must not be part of those manifests. The **Your own CA** option adds a second exclusion: leave out `tunnel-ca`, the Secret with your certificate authority's `ca.crt` and `ca.key`, so that an Argo CD prune can't remove it.